# Questions about organizations and accounts in Claude for Microsoft 365 sign-in

Enterprise Admin Console settings apply only to members who sign in to that organization from the Claude add-in for Excel, PowerPoint, Word, or Outlook. Several sign-in problems come down to which organization is involved.

**The browser page says "Signed in as" where "Authorizing for" should be. Why?**
The browser holds a session for a personal account or another Claude organization. "Authorizing for" followed by the wrong organization's name has the same cause. The member should switch to the correct organization before selecting "Authorize", or begin sign-in again if it's already selected. Logging out of a connected add-in deletes saved Outlook conversations and writing style.

**What if the right organization isn't offered?**
The member selects "Decline", logs out of claude.ai in that browser, and signs in with the work Claude account. An admin invites or provisions that account if the member can't switch to the organization.

**What does "Claude isn't available for your organization here" mean?**
Add-in sign-in isn't usable for this member in the organization they picked. Confirm that the Connection page under Desktop 3P is saved, that "Allow sign-in from the Claude add-in" is on under Office Agents, and that the person is still a member.

**We run several organizations and a member picked the wrong one. What now?**
Ask them to select "Sign out" in the add-in and sign in again.

**Can tenant restrictions interfere?**
Yes. "Couldn't load your organization's settings" means the add-in couldn't get settings from `api.anthropic.com`. If "Try again" fails, check that any tenant restrictions list this organization's ID, that any IP allowlist has the member's address, and that the network allows that domain.